**Q: New to this. What's the basic curl command to list telemetry destinations on the Claude API, and do I have to send a version header?**

Make a GET request to `https://api.anthropic.com/v1/organizations/telemetry_destinations` and pass your API key as a bearer token in the `Authorization` header:

```bash
curl https://api.anthropic.com/v1/organizations/telemetry_destinations \
    -H 'anthropic-version: 2026-10-21' \
    -H "Authorization: Bearer $ANTHROPIC_API_KEY"
```

Here `$ANTHROPIC_API_KEY` is an environment variable holding your key. The `anthropic-version` header is optional for the List Telemetry Destinations endpoint; this command sends it with the value `2026-10-21`. The request returns your organization's destinations, newest first. Claude Platform on AWS and Google Cloud (Anthropic managed) use different URLs and authentication for the same call.